To put a value such as the last name "Simpson" into a fillable PDF field, Anthropic's pdf skill has Claude write an entry that names the field, describes it, gives its page and states the value. The ID has to be the same `field_id` that `extract_form_field_info.py` reported, and the page number has to equal the `page` recorded in that script's output, field_info.json.

```
{
  "field_id": "last_name",
  "description": "The user's last name",
  "page": 1,
  "value": "Simpson"
}
```

A list of such entries makes up `field_values.json` in the anthropics/skills workflow.